**One file in our zipped plugin turned into a little text file containing just a path. We serve our marketplace over HTTPS to Claude Desktop on 3P. What happened?**

That file was most likely a symbolic link in the zip, unpacked by an older app. Versions of Claude Desktop before 20.10192.0 replace a symbolic link with a text file that holds only the path of the other file. Claude Desktop 20.10192.0 or later replaces the link with a copy of the file it points to, provided that file is in the same archive.

Rebuild the plugin's zip archive with the files themselves in place of symbolic links, and update the archive's `sha256` in `marketplace.json`.